**Briefing: the Melso plugin in the Claude marketplace**

Melso is a plugin listed in the plugins area of the Claude marketplace on claude.com. Its listing page is https://claude.com/marketplace/plugins/melso.

*Maker.* The listing credits the plugin with the line "Made by Melso". The name Melso therefore appears in three roles on the page: it is the title of the plugin, the name of its maker, and the place where the work that the plugin supports is done.

*Status.* The plugin carries the label "Anthropic verified". That label and the maker credit are separate pieces of information. Melso made the plugin, while the verification label names Anthropic.

*Purpose.* The listing describes the plugin in one sentence: "Work with your company's expenses, income, taxes and Gestiones in Melso." The sentence is addressed to someone acting for a company, and it names four areas:

1. expenses
2. income
3. taxes
4. Gestiones

The first three are ordinary financial categories and are written in lower case. The fourth, Gestiones, is printed with a capital letter and is not defined in the description. All four are tied to the closing words "in Melso", so the stated purpose is handling these company matters within Melso itself.